**`manifest.json` in `~/.claude/skills/` before Claude Code v2.1.280**

A file named `manifest.json` in `~/.claude/skills/`, the directory for personal skills, had a side effect in Claude Code versions before v2.1.280. It caused Claude Code to move the skill folders listed in that file into a timestamped folder under `~/.claude/skills/.trash/`. Once moved, those skills stopped loading. Moving a skill's folder back into `~/.claude/skills/` restores it, as long as Claude Code has not yet deleted it.